A travel company has two Claude products: an itinerary chat that calls the Messages API through Claude Models on Google Cloud (Anthropic managed), and a back-office agent built on Managed Agents. The lead engineer wants both to hand declined requests to another model without anyone writing retry code.

Only the chat qualifies. Server-side fallback, which retries a refused request on another model inside the same API call, is available solely on the Messages API. It is in beta on select models on two platforms: the Claude API and Claude Models on Google Cloud (Anthropic managed). The chat's requests need the `fallbacks` field, a supported model such as Claude Sonnet 5.6, and the beta, `server-side-fallback-2026-07-01` or `server-side-fallback-2026-06-01`.

Managed Agents does not offer the feature. The back-office agent has to handle the refused turn in the way that Anthropic's "Refusals and fallback" guidance describes.